# Prefix reference for an Amazon S3 bucket used by Enterprise Frontier Safeguards

An Amazon S3 bucket that serves as customer-owned storage for Enterprise Frontier Safeguards (EFS, beta) holds Anthropic's objects under several prefixes. When the bucket uses `safeguards-data/`, every entry below also describes the prefix of the same name inside it.

## `slab/`
On Claude Platform, Anthropic deletes these objects through the maintenance role, and it deletes one only when all of its contents are past their retention period. Anthropic searches each day's objects for candidates for a limited number of days. An object not deleted within that window stays, since no lifecycle rule in the setup files deletes it.

## `slab-manifest/`
Anthropic's software never deletes anything here, so the object count keeps growing.

## `media/`
On Claude Platform, the maintenance role handles deletes here too. The media-erasure role can also permanently delete object versions, because the bucket policy statement that blocks version deletes, `NobodyHardDeletesSlabVersions`, covers only `slab/` and has no counterpart for other prefixes. A write that's interrupted or repeated can leave objects that Anthropic no longer tracks. Those objects remain encrypted, and the monthly cleanup that looks for them can leave them in place.

## Transcripts and review files
The transcripts and review roles can permanently delete Transcripts, Safety Cases, summaries and Safety Notices. They can't do so for your team's responses.

## Handling rule for all prefixes
Don't alter or remove what Anthropic writes. While a workspace uses the bucket, that includes the leftover objects described above. If keeping them isn't possible, contact your Anthropic account team. The exception is when you're deleting the storage destination, Anthropic's record of the bucket, which has its own cleanup steps.